**Best and weakest languages relative to English**

Of 14 published non-English languages, Spanish comes closest to each Claude model's English score: 99.8% on Claude Fable 5.2, 99.6% on Claude Opus 5.6, 99.2% on Claude Sonnet 5.6 and 98.1% on Claude Haiku 5.5, where Brazilian Portuguese matches it. Yoruba is furthest away, at 98.5%, 97.2%, 95.0% and 87.0% for those models in the same order. Each number is relative to that model's own English result and is not a ranking between models. They are Anthropic's zero-shot Global-MMLU scores.